**Claude in Chrome: usage limits**

Claude in Chrome counts against the same plan limits that apply to Claude and Claude Code, because usage limits apply across interfaces. Browser interactions are more compute-intensive than regular chats with Claude, so users can expect the extension to consume more of their limit. Its long-running workflow capabilities let tasks continue for extended periods, and such tasks may take up more of the usage allocation.